**Code review: changing the model in a Python script that continues long responses**

The script under review uses the Anthropic Python SDK. Its first request follows the pattern in the May 8, 2024 Claude Cookbook notebook on sampling past max tokens:

```python
import anthropic

client = anthropic.Anthropic()
MODEL_NAME = "claude-haiku-4-5"

message = client.messages.create(
    model=MODEL_NAME,
    max_tokens=4096,
    messages=[{"role": "user", "content": "Please write five stories."}],
)
```

The author plans to point `MODEL_NAME` at Claude Haiku 5.5 and then add a follow-up request whose last message is an assistant message holding the cut-off text, a technique known as prefill.

**Client setup: approved.** No key appears in the code because `anthropic.Anthropic()` takes it from the `ANTHROPIC_API_KEY` environment variable. The setup notes should list that variable along with `pip install anthropic` (`%pip install anthropic` for notebook users).

**First request: approved.** The `client.messages.create` call passes `model`, `max_tokens` and `messages`. Keep in mind that `max_tokens=4096` bounds only this one response.

**Model change plus prefill: blocked.** The two planned edits conflict. Prefill is accepted by the legacy Claude Haiku 4.5, but Claude Haiku 5.5 would answer the follow-up request with a 400 error. Choosing Claude Opus 5.5, Claude Sonnet 5.5 or Claude Fable 5.1 would fail in the same way, since none of them accepts a request that ends with an assistant message. If the script moves to a current model, the follow-up should be a new user turn such as "Continue exactly where you left off."